Priya leads a small platform team whose pages land on whoever is awake, and she wants Claude to help in the incident channel without writing every playbook by hand. The `oncall-setup` skill in Anthropic's GitHub repository anthropics/oncall-kit is built for this. A skill is a markdown instruction file that tells Claude how to do one job, and this one bootstraps a Claude-assisted on-call for a channel or repo. It has Claude discover the available connectors, mine the team's incident history into draft triage playbooks, interview a human about policy, validate the result against held-out incidents, and install the scheduled routines. Before adopting it, Priya should know that oncall-kit is a reference implementation: it is not maintained and does not accept contributions.